An anchor tag plus a set of style rules is the recipe for either Claude button in the Claude Platform OAuth beta, which is prerelease and can change. The opening tags are:

```html
<a class="claude-button" href="/auth/claude">
<a class="claude-button" href="/claude/billing/link">
```

The style rules, which both require, are the Claude button CSS. The first tag comes from the sign-in sample, `sign-in-with-claude.html`, and the second from the Linked billing sample, `link-your-claude-organization.html`.